`summary_tool` handles summarization requests inside each per-city `ReActAgent` in the Claude Cookbook "Multi-document agents" notebook (Python, LlamaIndex, published March 2, 2024, LLM set to Claude Opus 5.5). It wraps a query engine built from the city's `SummaryIndex`. Two recorded queries used it: "Summarize about the sports teams in Boston" through the Boston agent, and "Give me a summary on all the positive aspects of Chicago" through the Chicago agent.

```python
QueryEngineTool(
    query_engine=summary_query_engine,
    metadata=ToolMetadata(
        name="summary_tool",
        description=(f"Useful for summarization questions related to {wiki_title}"),
    ),
)
```